A recipe-planning app has passed its tests, and the developer wants to understand exactly what the model name in each Claude API request points to before launch. A teammate mentioned "aliases" and "pinned snapshots" in a standup, and the developer has been guessing at the difference from forum posts.

Claude Platform documents this directly. The page titled "Model IDs and versioning", at https://platform.claude.com/docs/en/about-claude/models/model-ids-and-versions, explains how pinned snapshots work, how aliases work, and how model IDs work, all in one place. A model ID is the string that identifies a model on a given platform.

Those strings can differ by platform. Claude Mythos 5.1, which only verified organizations can use, is `claude-mythos-5-1` on the Claude API and `anthropic.claude-mythos-5-1` on Amazon Bedrock.